**My understanding is that `contract_version` in Claude for Manufacturing goes up every time the data in a payload is updated. Correct?**

No, it follows the shape and not the data. Every handoff contract in the plugin, meaning the defined structure one skill emits and another consumes, carries a `contract_version` integer. That integer increments when the shape changes; new values in the same shape leave it alone. A consumer reading an older version reads the fields it knows and treats the rest as absent. What happens next depends on each field's declared missing behavior: Required blocks and names the missing field and the skill that should supply it, Degrades proceeds and states the limit in words, and Optional needs no comment.